**Runbook: a report page loads empty during a browser use session**

Use this runbook when Claude, working through the Claude API's browser use tool (`browser_toolset_20260801`), opens a report that is built with JavaScript and gets no content back. The executor is your application's code that carries out each call in your own browser.

*Step 1: confirm that the load was accepted.* `navigate` opens only `http` and `https` addresses. A `url` such as `example.com/reports` should be read as `https://example.com/reports`, while a `file:` or `data:` address must get an error result. A successful call answers with a brief acknowledgment and adds a `browser_state` block if the URL or title of the tab changed. Passing `"reload"` as the `url` loads the page again, and `"back"` and `"forward"` step through history.

*Step 2: allow time for rendering.* The `wait` member pauses for `duration` seconds, anywhere from 0 to 30.

*Step 3: read the content again.* `get_page_text` gives the visible text as plain text and puts the main article content first, which fits a text-heavy report.

*Step 4: look for failures underneath.* Two diagnostic members are off by default and need enabling in the toolset entry:

```json
{
  "type": "browser_toolset_20260801",
  "configs": {
    "read_console": { "enabled": true },
    "read_network": { "enabled": true }
  }
}
```

`read_network` lists the tab's requests with method, URL, status, MIME type and timing, so a failed data request shows up by its status. `read_console` lists log, warning and error lines. Each prints one entry per line and covers only what happened since the previous read, so a second call will not repeat earlier entries.

Whatever the page supplies, including titles and URLs, remains untrusted input.